A city council meeting summarizer on Claude Haiku 5.5 is about to accept full agenda packets instead of short excerpts. Its developer assumes cost will simply scale with length, especially since the packets are reused between questions.

Claude Haiku 5.5 is priced by prompt length on the Claude API. Prompts over 100,000 tokens cost five times as much per million tokens (MTok) as prompts up to 100,000, and this includes the prompt caching prices.

| Per MTok | Up to 100,000 tokens | Over 100,000 tokens |
| --- | --- | --- |
| Base input | $0.10 | $0.50 |
| 5-minute cache write | $0.125 | $0.625 |
| 1-hour cache write | $0.20 | $1 |
| Cache hit or refresh | $0.01 | $0.05 |
| Output | $0.50 | $2.50 |

Cache reads and writes count toward a request's prompt length, so a cached packet can still put a request in the higher tier.